**Q: My Zoom Contact Center Smart Embed runs fine in a local HTML file but fails once it's hosted. I'm guessing other developers report this too?**

They do. The partner-built Zoom plugin for Claude, in Anthropic's knowledge-work-plugins repository, has a Contact Center reference drawn from common recent Developer Forum asks, and it names two common Smart Embed problems. One is yours: the hosted environment fails while a local HTML test works. The other is a login popup that completes while the embed never receives the session. The reference groups both under the heading "Smart Embed Login/Origin Problems" and gives them a single answer pattern.